**Why would I set a strict default on an MCP toolset and then loosen nearly every tool one by one?**

Because the default catches the tools you haven't looked at. In Claude Managed Agents (beta), `always_ask` in the MCP toolset's `default_config` makes any tool without its own permission policy wait for approval, including one the MCP server adds later. You then list the known tools in `configs` and give each `auto`, so the server evaluates their calls. That applies to tools that only read data and to tools that change it. Keep `always_ask` on a data-changing tool whose changes outside the sandbox you can't undo. Custom tools follow similar reasoning: `auto` normally, and `always_ask` if you can't undo the effects or if relayed end-user text alone shouldn't make the tool run.